**What do I feed the breakdown-to-next-report skill, and in what format?**

This Claude for Manufacturing skill takes four kinds of input. The first is the breakdown event itself, which comes from a user report or a maintenance work order and arrives through conversation, a CMMS (maintenance system) connector or a maintenance export. It captures the asset, the time down, the symptom and any fault codes. The second is the sensor window around the failure, supplied as a CSV from a historian export that can be scheduled or run on demand. Third are technician photos, as images that are uploaded or come from M365. The rest is whatever the two member skills, `breakdown-diagnosis` and `daily-production-report`, read on their own.